The priority item after an element chart is finished is the list of what remains unproven: the gap list in a civil chart, the needs-evidence list in a patent chart. It appears in a single-screen summary beside the claims or counts, targets, jurisdiction, phase, counts of elements in each state, and file locations. That summary repeats that each cell is only a lead and that the draft chart is no contention, brief or order of proof. Claude is directed to produce it by `/claim-chart`, from the litigation-legal plugin in Anthropic's claude-for-legal repository.